`data` is the array of time buckets in the response of `GET /v1/organizations/analytics/usage_report`, the legacy Claude API token usage report for Claude Enterprise organizations (API key scope `read:analytics`). Buckets are ordered oldest first, one for each `bucket_width` interval, and a page carries no more than `limit` of them. An interval without usage still gets a bucket, whose `results` list is empty. Every bucket has two RFC 3339 timestamps: `starting_at`, which is inclusive, and `ending_at`, which is exclusive.

```bash
curl -G https://api.anthropic.com/v1/organizations/analytics/usage_report \
    -H 'anthropic-version: 2026-10-21' \
    -H "Authorization: Bearer $ANTHROPIC_API_KEY" \
    -d 'starting_at=2026-09-01T00:00:00Z' \
    -d 'bucket_width=1h' \
    -d 'limit=24'
```